**Should each subagent get a copy of my main agent's whole system prompt and policy documents, just to be safe?**

No. To cut latency in a Claude API agent, hand independent lookups or checks to small subagents and give each one only the context its job requires. A subagent on the Messages API is a separate request with its own `messages` array, so it sees nothing beyond what you send. In the Claude Cookbook's latency demo (November 2026), only the Opus 5.5 orchestrator, which decided an insurance claim, received the underwriting manual. The Haiku 5.5 subagents got the claim record, one question each and a one-line system prompt, since they were only looking up facts. All five decisions still came out correct.